**Q: I've built a few MCP servers and assumed that once roots are set up, the SDK blocks out-of-bounds paths for me. Correct?**

No. The Model Context Protocol (MCP) SDK doesn't automatically enforce root restrictions. Roots identify the files and folders on the local machine that a server has been granted access to, but enforcing that limit is the server developer's job. A typical pattern is to write your own helper function, such as `is_path_allowed()`, that checks whether a requested path falls within one of the approved roots and returns true or false. Call it in any tool that accesses files or directories, before the tool performs the actual file operation.